Claude Desktop can update itself after deployment, and an Intune administrator running a Windows fleet for Claude for Government needs Intune to go on showing the app as installed when that happens. Deploying the `.msix` package as a Win32 app achieves this. Anthropic publishes the tooling for that approach, a set of install and detection scripts for Intune.